Argo CD users with a running Claude Enterprise MCP tunnel stack should first turn off automated sync, and leave it off until the forward proxy change is verified. The change itself is one environment entry that both the setup component and the tunnel client receive:

```yaml
{name: HTTPS_PROXY, value: "http://proxy.example.corp:3128"}
```

Merge it into the Helm `values.yaml`, reusing an existing key like `tunnel` where the file has one. The entry goes in two lists, `tunnel.client.extraEnv` and `setup.extraEnv`.